**Troubleshooting: the Claude eval commit is far larger than expected**

*What you see.* After building an eval for a Claude-powered app with `/claude-api build-eval`, you stage `.claude/hillclimb/<flow>/` by hand, and Git lists many more files than the runner, inputs and grader account for.

*What to check.* Look for `traces/` among the staged paths. It holds the eval's transcripts, and the recommended commit leaves it out.

*Measure before choosing.* Count files and bytes under the flow directory with `traces/` and without it, then add the runner and input files wherever they are kept:

```bash
find .claude/hillclimb/<flow>/ -type f | wc -l
find .claude/hillclimb/<flow>/ -type f -not -path '*/traces/*' | wc -l
du -sh .claude/hillclimb/<flow>/ .claude/hillclimb/<flow>/traces/
```

The workflow bases its commit question on actual counts of this kind.

*Pick one of three outcomes.*

- **Commit the eval.** This recommended option covers the runner, inputs, grader and the flow directory minus `traces/`.
- **Commit the eval and transcripts.** The extra bulk is justified only when you want the transcripts in the repo as evidence in their own right.
- **Don't commit.** Choose this for a one-off eval that you do not plan to run again.

*Fix for the recommended option.* Unstage the flow directory, add these lines to `.gitignore` so that derived and bulk output stays out, and stage the directory again:

```
**/traces/
report.html
state.json
trajectory/
```